The marketing team at a garden supply shop complained that Lena's bot flooded their Slack thread, because she forwarded everything her agent produced. They want one sign of life and one answer.

The Claude Cookbook's Slack data analyst bot has a Python function for this, `relay_stream`, which bridges a Claude Managed Agents session's event stream (a beta API) and Slack. The core of its loop:

```python
summary = ""
posted_progress = False
for ev in client.beta.sessions.events.stream(session_id):
    t = ev.type
    if t == "agent.message":
        for b in ev.content:
            if b.type == "text" and b.text.strip():
                summary = b.text
    elif t == "agent.tool_use" and not posted_progress:
        app.client.chat_postMessage(
            channel=channel, thread_ts=thread_ts, text="Running analysis..."
        )
        posted_progress = True
    elif t == "session.status_idle":
        break
```

Each non-empty text block replaces the previous one, so the latest becomes the final summary. "Running analysis..." appears once, on the first `agent.tool_use` event. After `session.status_idle` breaks the loop, the function posts the summary and uploads the files that the agent wrote.